Some subagents do too little to need a context of their own. The 2026-10-09 audit of the support-desk example in anthropics/single-agent-loop-kit found two. Returns ran a four-step procedure over three API calls, at about 2,700 input tokens per call in 25% of traces. Account had a two-sentence prompt over three API calls, at about 1,060 input tokens per call in 15% of traces. The as-tool run's `PLAN.md` marked both for absorption into the main agent with the verdict `fold`.